`messages` is the array in an Inference hooks prompt frame (Claude Enterprise only) that contains the conversation transcript up to the current model call. Your AI security server reads it to decide on a verdict. Each entry has a `role` and a `content` array of blocks distinguished by `type`.

```json
{
  "role": "user",
  "content": [
    { "type": "text", "text": "Summarize the attached report." },
    {
      "type": "attachment",
      "file_name": "q2-report.txt",
      "media_type": "text/plain",
      "size_bytes": null,
      "text": "Q2 revenue grew 14% quarter over quarter..."
    }
  ]
}
```

Note that `size_bytes` can be null.